An indie developer is adding Claude account login to a podcast-editing desktop app registered as a public client. The sample code he borrowed builds a signed credential for each token request, and he can't tell whether his app needs that step.

With signing in with Claude (in beta), it doesn't. A public client sends no client assertion. Out of the client authentication parameters, the only one it sends is `client_id`, so the assertion code can be removed.

Being public doesn't narrow how he starts the login. He may use a standard authorization request, which carries the authorization parameters in the query string, or a pushed authorization request, which sends them in a request body to `https://auth.claude.com/v1/oauth/par`. A public client can also request all four sign-in scopes: `openid`, `email`, `profile`, and `offline_access`.